Tagging forty years of a radio station's playlists ate through the spending ceiling on the job, and everything halted. The station's developer is hunting for a restart command.

A Claude Managed Agents (beta) session that went idle with `stop_reason.type` of `budget_reached` needs no such command, and no event you send resumes it. The paused work resumes automatically once you change the budget to a value above the list cost already consumed, or remove the budget. The amount is in cents, so "500" is $5.

On resuming, the session emits a `workflow_run.status_running` event for each workflow run that the budget paused, which the developer can watch for as confirmation. There is one exception: a run that an interrupt paused stays paused. If someone interrupted the 1990s batch earlier, raising the budget doesn't restart that run.